**How to Put a Weekly Task on a Schedule in Claude Tag**

Claude Tag can run a repeating task as a routine, which is work that Claude carries out on a schedule and posts in the channel without being mentioned each time. A small task makes a good first routine.

1. **Pick the task.** Choose something small that you already ask for every week.

2. **Write one message to @Claude.** Include what Claude should read, what it should look for, what it should post, when it should run (the day and the time), the format, and what to do when there is nothing to report. For instance:

   ```
   @Claude every Friday at 4pm, read this week's messages in this channel and post a bulleted list of the decisions that were made. If no decisions were made, post nothing.
   ```

3. **Confirm the setup.** Ask for the channel's list of routines and check that the entry matches what you meant. Either of these messages works:

   ```
   @Claude what routines do you have set up in this channel?
   ```

   ```
   @Claude !scheduled
   ```

4. **Shape the first post.** Regard the first result as a draft. Reply in that post's thread with what you want different, such as "put the name of the person who made each decision at the start of the line." Claude reads the feedback, learns from it, and applies it to every later run. Early shaping keeps the routine worth reading and prevents it from becoming one more message the channel scrolls past.

The setup is finished when the routine list shows what you intended and the first post's thread contains your change.